In the IP Legal plugin from the Claude marketplace, `cold-start-interview` is the skill that interviews the user to learn their intellectual property (IP) practice and then writes their practice profile. It is intended for first install, when the practice profile is missing or still contains placeholders. The listing also names re-onboarding as an occasion for running the skill.